**A retrospective with holes in the early chapters**

For a project retrospective, an observatory's software group wants to reread the sessions its engineers ran on their own computers. Transcripts from recent weeks load through the Compliance API, while the oldest saved IDs fail.

Retention can produce this pattern. A session on a user's machine is called a local session, and once all of its activity has aged past the retention period, these two endpoints return 404 `Local session not found.` with type `not_found_error`:

```text
GET /v1/compliance/apps/sessions/local/{session_id}
GET /v1/compliance/apps/sessions/local/{session_id}/messages
```

The period that counts is the one that applies to the organization that ran the session. Because the message also covers other causes, such as zero data retention or an ID that never existed, the group should check `GET /v1/compliance/apps/sessions/local`. A session that no longer appears there has no retrievable transcript.